In `axt-verify` output, Pending labels an Access Transparency event whose index is past the end of the latest published checkpoint of the transparency log (beta). A checkpoint is the signed statement covering the log's entries so far, and a brief lag after an event appears is normal. Under `axt-verify run`, the event is recorded and then verified on a later run, once a checkpoint reaches it. Should that take more than 24 hours, the event is failed.